**Q: After an `exhausted` error, my Managed Agents session went idle with `requires_action`. I thought a dead turn meant nothing was left to do. What happened?**

A dead turn can still leave a tool call open. In the Claude API's Managed Agents beta, a `session.error` with `retry_status` type `exhausted` ends the turn, but the session can go idle with `requires_action` if a tool call still waits on the client. So the state you saw is expected behavior.

Error handling for `exhausted` should therefore allow for more than one outcome: an ordinary return to idle, an idle state with `requires_action` because a call is pending on your side, or, when the session has `async_tools` enabled, a session that stays `running` with no time limit.